**Q: I heard the menu of next steps at the end of claude-for-legal's privilege log review has five standard options, but that Claude can adapt them. Is that so, and what are they?**

Yes on both counts. The next-steps decision tree that closes the privilege-log-review skill, in the litigation-legal plugin of Anthropic's claude-for-legal repository, has five default branches:

1. draft the X
2. escalate
3. get more facts
4. watch and wait
5. something else

The skill calls these branches "a starting point, not a lock-in." Claude is told to customize the options to what the review just produced, following the `## Outputs` section of CLAUDE.md, and the lawyer picks which one to take.